At a bakery chain, the store-operations Slack workspace tells Claude to keep answers brief and has Claude switched off. The developer wants Claude active in the recipe-scaling channel only, with one extra rule about metric units. She worries that the new rule will erase the brevity rule and that the workspace's off state will block her.

Neither happens in Claude Tag, Claude as a teammate in Slack. A channel's instructions add to its workspace's instructions, so she stores only the metric-units rule on the channel and the brevity rule still applies. The on/off setting follows a different rule: a channel can turn Claude on while its workspace keeps Claude off.

She can make both changes through the Claude Tag API, in beta for Claude Enterprise organizations, using a key with the `read:claude_tag` and `write:claude_tag` scopes.